A nonprofit's developer is compiling an inventory of the documents that program staff keep in Claude Docs. His first attempt looked only at chat messages. His second found the documents but discarded them, because his filter dropped anything with no versions.

The Compliance API for Claude Enterprise lists Claude Docs documents separately, through the List code artifacts endpoint. Each one has `artifact_type` set to `claude_docs`, which is the value his inventory should select on. A document's `versions` list is empty and its `published_version_id` is `null`:

```json
{
  "artifact_type": "claude_docs",
  "versions": [],
  "published_version_id": null
}
```

These values are normal for a Claude Docs document, so the filter has to go. Fetching a document's current text uses its artifact ID instead of a version ID. Downloading Claude Docs through the Compliance API is in beta.